Estimating the work to drop stored keys from a library's book-blurb service, a developer has budgeted a week for "token renewal code." He assumes that credentials which expire quickly mean his application must watch the clock and log in again.

Workload Identity Federation removes that line from the estimate when the service uses an Anthropic SDK. The flow has three stages:

1. The identity provider issues a JWT, a signed identity token, to the workload.
2. The SDK exchanges the JWT for a short-lived Anthropic access token.
3. The SDK sends that access token on every Claude API request.

Before the access token expires, the SDK runs the exchange again on its own. His application code constructs the client with no API key, calls the API as usual, and contains no refresh logic.